# Cheat sheet: Claude Code tasks related to conversation history

## Check the code that builds your Claude requests

Models with preserved thinking, such as Claude Fable 5.1 and Claude Haiku 5.5, tie each thinking block (reasoning resent from an earlier turn) to the `system`, `tools`, and messages before it. Code that alters any of these between requests can cause a 400 error and is the code to fix.

1. Update Claude Code with `claude update`.
2. Open the repository that builds the requests.
3. Enter the prompt:

```text
/claude-api preserved-thinking-migration
```

## Continue a conversation that another organization started

Claude Code and the Claude Agent SDK can respond with a 403 error here, and this holds for any model. Only a credential from the conversation's original organization continues it.

Begin by unsetting keys and tokens from other organizations, since one left in place can override your other credentials. Then match your situation:

| Situation | What to use |
| --- | --- |
| Working on your own machine | Sign in to the original organization |
| Running in a CI job, server, or similar workload | That organization's Workload Identity Federation settings |
| No sign-in or federation settings for that organization | One of its Developer API keys |
| No access to that organization at all | A new conversation |

## Telling the two errors apart

A 400 error from a failed prefix check, the test that what preceded a thinking block is unchanged, points to request-building code, so run the audit. A 403 error on a conversation from another organization points to credentials, and the audit won't address it.